**Briefing: august Digital Twins for product, marketing and research teams**

**What it is.** august is listed as a connector in the Claude plugin marketplace, where its tagline reads "Understand your users with august Digital Twins". The product makes digital twins of a company's users. By august's account, the twins are trained on the company's own data to "think, decide, and respond the way each person actually would".

**Who it is for.** august says the connector was built for product, marketing and research teams that need insight into their users at the pace their work moves.

**What august claims.** The listing states that a team can pressure-test its messaging, validate a shift in positioning, or get a read on a launch, and that this takes minutes instead of weeks.

**What setup involves.** An existing august workspace is not needed beforehand. The listing says that someone without one can tell Claude "set me up on august", supply a name and choose a vertical, and Claude creates the workspace right away. Connecting data comes next, because august builds the twins from the team's user data.

**What a group request looks like.** Among the prompts august recommends trying first, two are aimed at groups of twins. The first asks for a focus group and a comparison across segments: "Run a focus group on our new onboarding flow and show me where the segments disagree". The second sends a survey to one kind of user: "Survey trial users on the one feature they went looking for and could not find".